**Q: Surely a compacted conversation is a clean slate? We planned to reword our system prompt right after the summary arrives.**

It wasn't one in Anthropic's November 9, 2026 test on the Claude API, which ran Claude Opus 5.5 and Claude Fable 5.2 with adaptive thinking and `prefix_mismatch_behavior` set to `"error"`. Compaction summarizes the context once the prompt passes a token threshold, and in that test the reply held a compaction block followed by a thinking block. The next request sent the reply back with one new user turn. Unchanged, it succeeded. With a reworded system prompt it got a 400 error, and adding one tool to `tools` produced the same error. Each model ran one conversation of each kind.